Token limits of 4,000,000 input and 800,000 output tokens per minute on the Claude API's Scale tier are lower than the limits for models such as Claude Opus 5.6. The matching figures are 1,500,000 and 300,000 on Build, and 500,000 and 100,000 on Start. They do not apply to Claude Mythos 5.2, Mythos 5.1, or Mythos 5, because those three models share a different set. These numbers belong to Claude Fable 5.2 and, as a separate shared group, to Claude Fable 5.1 and Claude Fable 5.